`/update` is a command in the Productivity plugin from the Claude marketplace. Run on its own, it does two things: a quick triage of stale items and a check for gaps in memory. It is the quick form of the command, in contrast to `/update --comprehensive`, which performs a deep scan of email, calendar, and chat.

```
/update
```